A Model Context Protocol (MCP) client may show a server's software name and version on screen, write them to logs or use them while debugging. It SHOULD NOT branch its behavior on them or base security decisions on them, because the server reports these values itself and nothing in the protocol verifies them. In specification version 2026-07-28, servers SHOULD supply them in the `DiscoverResult` returned by `server/discover`, under `_meta['io.modelcontextprotocol/serverInfo']`:

```json
"_meta": {
  "io.modelcontextprotocol/serverInfo": {
    "name": "ExampleServer",
    "version": "1.0.0"
  }
}
```